**Q: If the final outputs look good, there's no reason to dig through the run transcripts when refining a skill with skill-creator, correct?**

That's mistaken. Under its "keep the prompt lean" principle, the skill-creator skill in Anthropic's claude-plugins-official repository tells Claude to read the transcripts of the test runs, not just the final outputs. The principle is about removing parts of a skill that aren't pulling their weight, and transcripts show what the model spent its time on along the way.

If the skill appears to be making the model waste a lot of time on unproductive work, Claude can try removing the parts of the skill that cause this and see what happens.